**Postmortem: a control changed its result and no alert fired**

*Background.* The Security posture page in claude.ai Organization settings rates a Claude Enterprise organization's settings against Anthropic's recommended controls. Our team marked `oauth_conditional_access` as Completed. It is a manual control, so a person decides its result through an attestation, a recorded statement of where the organization stands. Our SIEM alerted only on Security posture activities from the Compliance API Activity Feed.

*What happened.* The attestation had been saved with the default end date, 90 days after the save. When that `review_date` arrived, the attestation stopped applying and the control went from Passed to Not attested (`not_attested`), which is the result of any manual control with no attestation in effect. An automatic control in the same position would have gone back to the outcome of its check.

*Cause.* We had assumed that every ending produces an activity. The feed records attesting, changing an attestation and clearing one. When an attestation ends automatically, it writes an activity only sometimes. An attestation can end in three ways:

1. A person clears or changes it.
2. Its `review_date` arrives.
3. On an automatic or information-only control (one reported without a rating), the current value changes. For an accepted risk on some automatic controls, a passing check ends it as well.

The second and third endings happen automatically, so our alerting had a gap for both.

*Fix.* A scheduled job now also calls the Security posture results endpoint, which reports each listed control's result at the moment of the request. A call covers one organization and carries no history, so the job calls once per organization and compares the answer with its own saved copy of the previous run. The feed remains our record of who changed what and when.